A pharmacy chain's store-hours kiosk answers shoppers instantly on Claude Sonnet 5.5 because its developer told the model not to deliberate before replying. In a trial on Claude Opus 5.6 (`claude-opus-5-6`), every Messages API call fails with a 400 error.

The culprit is `thinking: {"type": "between_tools"}`. On Claude Sonnet 5.5, that setting turns off up-front thinking, but Claude Opus 5.6 does not accept it. Two fixes work: change the type to `"adaptive"`, or omit the `thinking` parameter (`Thinking` in C# and Go). Adaptive thinking is on in both cases.

```json
{
  "model": "claude-opus-5-6",
  "max_tokens": 16000,
  "thinking": { "type": "adaptive" },
  "messages": [{ "role": "user", "content": "When does the Elm Street store close?" }]
}
```

If the kiosk should think less, the developer can set a lower effort level, such as `"output_config": {"effort": "low"}`.